**Q: At my company, any internal fix means filing a ticket and waiting on the dev team. Does Anthropic's 2026 Agentic Coding Trends Report say anything about that changing?**

It does. The report predicts that domain experts, the hands-on people who understand a problem deeply, will gain confidence in using agents to initiate solutions themselves. That removes the bottleneck of filing a ticket and then waiting for development teams. Anthropic also predicts that productivity gains will extend across entire organizations, in three ways: problems not worth engineering time get solved, experimental workflows become trivial to attempt, and manual processes get automated. Both predictions belong to Trend 7, on non-technical use cases.